**Q: I'm trying to work out how one of our MCP OAuth credentials renews its access token. Which details does the Anthropic Terraform provider return about that?**

The refresh token configuration is at `items.auth.mcp_oauth.refresh` in the `anthropic_beta_vault_credentials` data source (provider `anthropics/anthropic`, public beta), if the credential supports token refresh. It has five read-only attributes:

- `client_id`: the OAuth client ID used when refreshing the access token
- `resource`: the OAuth resource indicator
- `scope`: the OAuth scope for the refresh request
- `token_endpoint`: a String marked Sensitive, the token endpoint URL used to refresh the access token
- `token_endpoint_auth`: a nested attribute containing `client_secret_basic`, `client_secret_post` and `none`